**Usage and Cost API (legacy)**

The Usage and Cost API is Claude's legacy reporting interface, made up of `/v1/organizations/usage_report/messages` and `/v1/organizations/cost_report`. Requests to it carry no beta header, and Claude Enterprise organizations can't use it. Integrations built on these two paths migrate to the Usage and Cost Analytics API, which is in beta and expects `anthropic-beta: analytics-usage-cost-2026-08-24` on each request.